**Building a per-user audit trail for a SIEM from Agent SDK telemetry**

A Security Information and Event Management (SIEM) platform can receive a per-user record of what a Claude Agent SDK agent did, provided end-user identity is first attached to the telemetry. Three kinds of activity make up the trail. Whether a tool call was allowed or denied, and what resulted, appears in `tool_decision` and `tool_result`, though some refused calls are not covered. Successful and failed connections to MCP servers appear in `mcp_server_connection`. Permission mode switches through `setPermissionMode()` or `set_permission_mode()` appear in `permission_mode_changed`.